**What an agent's output schema can express in the Claude Agent SDK**

Limiting a field to a set of allowed values, pinning it to one constant, making it mandatory, placing an object within another object and pointing to a shared definition are all possible when describing the JSON an agent should return. The matching JSON Schema features are `enum`, `const`, `required`, nested objects and `$ref` definitions. Values may be of any basic type, namely object, array, string, number, boolean or null. The Claude Agent SDK feature that supports these, subject to some JSON Schema limitations, is structured outputs, configured with `outputFormat` in TypeScript or `output_format` in Python.